The context window of a language model is the amount of text the model can look back on and reference while it generates new text. It serves as a "working memory" for the model. The term does not refer to the large corpus of data used to train the model, which is a separate thing. Context windows are a general property of language models rather than a concept unique to Claude.